A compliance officer at a community clinic keeps a home-made spreadsheet of which Claude tools staff may use with patient records. She built it from memory and hallway conversations, and she isn't sure it's right.

Her Claude Enterprise organization has applied the unified HIPAA configuration, where the rule is to process protected health information (PHI) only with features marked as covered by the Business Associate Agreement (BAA). The authoritative list is the Implementation Guide for HIPAA Entities on the Anthropic Trust Center, so she should check her spreadsheet against it.

She also needs the date on which the clinic accepted its BAA, because coverage depends on the BAA version. Chat and Cowork (local mode) need a BAA accepted after December 2, 2025. The configuration supports HIPAA obligations under the BAA, and compliance remains the organization's responsibility.